**Q: My understanding is that the disclosure skill in Bluesky Posts Skills looks at more than business ties, and that it runs on drafts rather than live posts. Is that so?**

That is so on both counts. The `bluesky-disclosure-and-claims-review` skill in the Bluesky Posts Skills plugin by Automations.app reviews organic post drafts, and the review takes place before a human publishes. Commercial relationships are one of four things that it examines. The other three are evidence-backed claims, privacy and editorial transparency. The skill's role is the review of the draft, and the act of publishing on Bluesky belongs to a person.